**Q: On Google Cloud's Agent Platform, my Claude Code `sonnet` requests started going to `us-east5` after 2.1.332. I had a region variable set for Sonnet 4.5. What happened?**

Claude Code 2.1.332 changed which variable those requests read. On Google Cloud's Agent Platform, `sonnet` and background requests now take their region from `VERTEX_REGION_CLAUDE_5_5_SONNET`. With only the `4_5` variable set, they go to `CLOUD_ML_REGION` or to `us-east5`. The same release moved the `sonnet` alias on Agent Platform to Sonnet 5.5. To choose the region for these requests on 2.1.332, set `VERTEX_REGION_CLAUDE_5_5_SONNET`.